**How to Run a Categorization Round on a Stalled Eval**

This procedure applies when you are tuning a Claude-powered app against a fixed eval, one change per round, and each round's variant lives in a directory named `vN/`. The artifact is whatever you have been editing to raise the score.

**1. Confirm the stall.** Look at the test score, which comes from cases the analyzer does not read. If it has failed to rise clear of the noise band for two or three consecutive rounds, even though the changes should have helped, do not draft another content edit. Give this round to diagnosis.

**2. Start a new analyzer.** Spawn a fresh, isolated subagent and hand it all remaining failures from the train split. Its job is to open each transcript and read until the root cause is evident, then file the case under artifact gap, grader disagreement, harness/infra, structural, or variance.

**3. Leave misfits unassigned.** Some failures match none of those five labels. Do not push them into the nearest one. A misfit suggests that the artifact may not be what limits that slice of cases, and changing the target is the better move there.

**4. Record the counts.** An ordinary round puts its content diff in `vN/change.md`. This round has no diff, so the file holds the number of failures in each bucket.

**5. Summarize for whoever owns the goal.** State that N of the remaining M failures are not artifact gaps, and say what each cluster needs.

**6. Dispatch by bucket.** Send each cluster to its own fix. A single content round aimed at every remaining failure would repeat the approach that just stalled.